**Q: I've worked with plenty of REST APIs, so I assume that changing an external key config in the Claude API means resending the whole object, or else the fields I skip get wiped. Correct?**

No. Update External Key, one of the Claude API's beta organization endpoints, is a partial update. Any field that you omit from the request is left unchanged, so you only need to send the fields that you want to modify. The operation uses the POST method on the path of the individual config:

```
POST /v1/organizations/external_keys/{external_key_id}
```

The `external_key_id` segment names the config to change. A POST to the same path without that ID, `/v1/organizations/external_keys`, creates a new config instead of updating one.